A freelance web developer is maintaining a client's Zoom integration and wants to know which wording brings up the reference on testing devices and connections before a call. In the partner-built Zoom plugin for Claude, part of Anthropic's knowledge-work-plugins repository, that reference is the probe-sdk skill, which covers the Zoom Probe SDK. Its front matter lists nine trigger phrases:

```yaml
triggers:
  - "probe sdk"
  - "zoom probe"
  - "@zoom/probesdk"
  - "media diagnostics"
  - "network diagnostic"
  - "preflight check"
  - "diagnose audio video"
  - "browser compatibility diagnostics"
  - "diagnostic report"
```

Three of the phrases name the SDK itself, while the other six describe the job to be done. She can therefore match a trigger without knowing the product's name, for example by asking Claude about a "preflight check" or a "network diagnostic" for her client's site.